**Q: My company rolled out Claude Code to several engineering teams. Is there any built-in way to see whether people are actually using it?**

Yes, the feature you want is Claude Code usage analytics. It lets an organization monitor how it uses Claude Code by tracking productivity metrics and adoption patterns across teams. Two groups are served: owners of Team and Enterprise plans, and Claude Console users. If your company pays through a Team or Enterprise plan, an owner can view the data; if it uses Claude Code through the Claude Console, the analytics are available there to certain roles. Individual Pro, Max and Ultra plans do not include Claude Code usage analytics at this time.